Adding a `compact_20260112` edit to a Messages API request, which opts in to threshold compaction (beta, automatic summarizing at a token trigger), calls for a model on the supported list. In the Haiku family, that means Claude Haiku 5.5. The 4.5 version is missing from the Messages API list on every platform, so Managed Agents is the one place where Claude Haiku 4.5 has its conversation history compacted.